"Features of Claude" is the sixth module in the Claude Academy course "Claude on Google Cloud", about Claude through Vertex AI. Its lessons are Extended thinking, Image support, Citations, Prompt caching, Rules of prompt caching, and Prompt caching in action. It closes with the "Quiz on features of Claude", a 5-minute quiz numbered 6 of 9, whose questions are answered for Claude Haiku 4.5, the course's model.